A partner at a mid-sized advisory firm in Osaka is staring at a backlog of dense Japanese documents from clients in several industries. She wants to know whether a large Japanese consultancy has already handed this kind of analysis to a language model, and for which clients.

Nomura Research Institute (NRI) is one such firm. NRI is a Japanese consulting and IT solutions company, and according to Anthropic's customer case study, it uses Claude in Amazon Bedrock, on AWS, to automate complex Japanese document analysis. The clients come from three sectors: financial, manufacturing and distribution. The case study says the work delivers measurable time savings and accuracy improvements across multiple industries. For the partner's question about which clients, NRI's use covers manufacturers and distribution companies as well as financial firms.